The "symptom, not investigation" check belongs to the task design part of the eval health checklist for Claude Platform, which is used to audit an evaluation suite (an eval) before trusting its scores. It applies to agentic cases, where an agent is asked to diagnose or fix something. The check asks how much investigative work the prompt hands over. A sound prompt contains only the symptom a user would plausibly report, and the agent must fetch everything else. A prompt that names the log line, the failing test or the file tests hint-reading instead of hint-finding.